A meal-kit service uses Claude for two jobs: tagging each recipe as vegetarian or not, and building a week's delivery plan around stock, allergies and budget. A manager suggests cutting the reasoning from both to save money.

Turning off thinking on the Claude Messages API makes Claude answer with no reasoning first. The gain is less time and fewer tokens on short, routine tasks like the tagging. The cost is lower quality on tasks with several steps, which describes the weekly plan. Many models don't allow thinking to be turned off, and code that turns it off fails on a model that always thinks.

Lower effort is the better first step for both jobs, because Claude can still think about a hard request. If the tagger is measured as too slow at `low` effort, set `thinking.type` for it alone, such as `"disabled"` on Claude Haiku 5.5 at `high` effort or lower.